A product manager has a feature that customers ignore, and she wonders whether changing the model behind it could matter. Anthropic's case study on Wordsmith, which builds AI-powered legal technology for in-house legal teams, records one such turnaround. Wordsmith's drafting capability was previously "fairly useless." Wordsmith implemented Claude as the core of its drafting engine, and according to the case study, drafting became the platform's most-used feature after that change. The case study reports a second measure as well: usage frequency per user doubled within months of the upgrade. For her planning notes, the product manager has two reported outcomes from Wordsmith, one about which feature customers use most and one about how often each user uses the platform.